**`str_replace_based_edit_tool` in a Python request**

`str_replace_based_edit_tool` is the `name` under which the text editor tool goes into the `tools` list of a Claude Messages API request, paired with the `type` `text_editor_20250728`. Including that entry lets Claude ask to view and modify text files. With the Anthropic Python SDK and `claude-opus-5-6`:

```python
client = anthropic.Anthropic()

response = client.messages.create(
    model="claude-opus-5-6",
    max_tokens=1024,
    tools=[{"type": "text_editor_20250728", "name": "str_replace_based_edit_tool"}],
    messages=[
        {
            "role": "user",
            "content": "There's a syntax error in my primes.py file. Can you help me fix it?",
        }
    ],
)
```